A project manager at an architecture firm has drawn up the timeline for launching Claude Cowork, Claude's feature for delegating multi-step tasks, on Claude Enterprise. He put the security team's sign-off first and scheduled every technical step to wait behind it. He has also started collecting vendor information by emailing questions around.

He can shorten both efforts. The review packet for a Claude Cowork deployment can be assembled from two places: the Anthropic Trust Center and the "Use Claude Cowork safely" article. The security review also does not have to block other work. It can run in parallel with the rest of Phase 1, the technical setup phase that covers identity, access controls, connectors and deployment.

In practice, he hands those two resources to the security reviewers and lets the identity and IT admins continue their setup steps while the review proceeds.